**Long tutoring conversations and the 0.49.0 release**

A developer at a language school runs tutoring chats that last a whole term. Her PHP code writes its own summaries of old lessons to keep conversations manageable, and she wants to know whether the Claude API offers something built in.

Compaction is the feature to look at. Version 0.49.0 of the Anthropic PHP SDK, released on 2026-09-15, added the `compaction` parameter and signed compaction blocks, both in beta. She needs 0.49.0 or later, and she should treat them as beta features.

Two more additions in that release touch her app. `input_transformations`, a field on beta message responses, gained `thinking_mismatch_allowed` entries, also in beta, so code that reads those entries should expect the new kind. The web fetch tool, which her tutor uses to retrieve articles, gained `url_sources`.